An agent that repairs accessibility problems in website code begins every task with a line from its harness: a generous token allowance, followed by updates on how much remains. The developer added it long ago as a guardrail. Costs on Claude Fable 5.2 look higher than the small fixes seem to justify.

The displayed allowance is worth an experiment, because its size changes how much Claude Fable 5.2 spends. In Anthropic's testing on coding tasks at `high` and `xhigh` effort, removing a large budget lowered cost with equivalent performance.

The developer should run the same tasks without the budget text and compare cost and results against the current setup.

This finding covers text in the prompt only. The Claude API's task budgets, a beta feature, weren't part of the testing, so the result says nothing about them.